**Q: We deleted a Slack channel and made it again. Does Claude Tag keep the same agent ID for it?**

No. Deleting and recreating a channel creates a new Claude Tag agent with a new ID. In Federated agent access, the agent ID (it starts with `cagt_`) is the last part of the identity token's `sub` claim, so tokens from the recreated channel carry a different subject than the old channel's did. An agent belongs to one Slack channel, except in cases such as a public channel shared with another workspace in your Enterprise Grid. If you pinned a rule to the old subject, look up the new channel's full subject on its **Advanced** tab in the console.